**Q: My Claude Code mod reads `notes.md` and looks up a stored value. I stubbed the file read with `e.path === 'notes.md'` and it never matches. How should both stubs look?**

A: The comparison fails because `e.path` arrives as an absolute path, so compare with `endsWith`. In a TypeScript test for `claude plugin test`, these stubs answer your mod's `$.fs.read` and `$.store.get` calls in Claude Code's place:

```typescript
const saved = new Map([['count', 7]])

on('fs.read', ($, e) => ({ value: e.path.endsWith('notes.md') ? '# Notes' : '' }))
on('store.get', ($, e) => ({ value: saved.get(e.key) }))
```

Each returns an object whose `value` field holds what the call resolves to in your mod. For `store.get`, `e.key` is the key that your mod requested.